An administrator of several organizations could easily pair one organization's ID with another's key while configuring Terraform for Claude Tag (beta API, Claude Enterprise only). The Anthropic provider expects an Enterprise Admin API key from the Claude Enterprise organization named in `organization_id`. That ID appears as **Organization ID** on claude.ai's **Settings > Account** page while the organization is active. When the key comes from elsewhere, the provider is stopped by the organization pin.